An operations lead setting up his startup's books has just finished adding wallets to Tres Finance and wants the whole transaction history brought in for every one of them. The first illustrative example in the TRES Finance plugin's `tres-data-collection-commit` skill covers this first-time onboarding. The user writes, "I just uploaded my wallets. Collect the data." Claude runs `get_viewer`, the user picks full data collection and all wallets, and after the user approves the summary, Claude calls:

```
triggerCommit(balancesOnly: false)
```

Setting `balancesOnly` to `false` requests transactions as well as balances. No wallet IDs are passed, since the run covers all wallets in the org. Claude reports the status, message and commit ID of the Commit (Tres's term for a data-collection run), then closes with a suggestion: "Next step: once collection finishes, run balance validation." Claude does not start validation itself, because the commit runs asynchronously.